Development on Fastly's edge cloud platform involves several stages: VCL code is written and linted, Compute applications are run locally, and services, caching, security and deployment are managed through the Fastly CLI and API. Fastly says in its Claude plugin marketplace listing that one plugin spans that whole lifecycle, namely the Fastly Agent Toolkit.